**Limits of resuming a Claude stream with a second user message**

Resuming with a second user message means sending the text saved from an interrupted Messages API stream back to Claude and asking it to continue. Two limits apply. The method works for text only, and it works on Claude 4.6 and later models, such as Claude Opus 5.5 (`claude-opus-5-5`). Models earlier than Claude 4.6 are handled separately, under the topic of error recovery in Anthropic's streaming documentation.